Copying the quickstart for her knitting-pattern assistant, a developer is tempted to delete two lines that disable web search and web fetch. Her assumption is that network limits bind only the commands inside the container, and that those tools go online by another route.

In Claude Managed Agents, the assumption is wrong. An environment's limited networking covers the agent's web search and web fetch tools as well. If the environment sets no `allowed_hosts`, a search yields no results and a fetch yields no page.

The quickstart environment of the Anthropic Terraform provider (beta) uses limited networking without `allowed_hosts`, so its agent turns both tools off:

```hcl
tools = [
  {
    agent_toolset_20260401 = {
      configs = [
        { web_search = { enabled = false } },
        { web_fetch = { enabled = false } },
      ]
    }
  },
]
```

Removing those lines alone would leave her with tools that come back empty.